**Runbook: Helm commands rewritten for an install named `tunnel-east`**

The Helm commands for removing one install of a Claude Enterprise MCP tunnel assume `values.yaml` and the name `mcp-tunnel`. An install deployed under another name uses that name wherever `mcp-tunnel` appears. This runbook makes the substitution for `tunnel-east`, which was deployed with Helm directly. It assumes that CA (certificate authority) fingerprints are recorded and a remaining install has passed its test. Select this install's cluster context first.

**Stop and uninstall.** Scale to zero, wait for the gateway pods to be deleted, then uninstall.

```bash
kubectl -n tunnel-east scale deployment/tunnel-east --replicas=0
kubectl -n tunnel-east wait --for=delete pod --timeout=330s \
  -l app.kubernetes.io/instance=tunnel-east,app.kubernetes.io/component=gateway &&
  helm uninstall tunnel-east -n tunnel-east
```

A timeout after 330 seconds calls for `kubectl -n tunnel-east get pods`. Look for a stuck pod before repeating the commands.

**Delete Secrets.** Do this after an Owner has revoked the install's tokens and any CA that nothing else uses. Run `kubectl -n tunnel-east get secrets` and look for the Secret named after the install (CA and server certificate, stored by setup), `tunnel-connect` (connect token), `tunnel-setup` (setup token), `tunnel-ca` (your own CA) and `tunnel-tls` (your own server certificate). Replacing a connect token or your own CA changes the Secret's name, so edit the command to match what the list shows.

```bash
kubectl -n tunnel-east delete secret tunnel-east tunnel-connect
kubectl -n tunnel-east get pods,secrets
```

**Confirm.** The final list should hold nothing from this install. (Renewal pods that stay are an exception only on Argo CD.) A failed setup Job or its pods may remain, and this command removes the Job and its objects:

```bash
kubectl delete job,sa,role,rolebinding,netpol -n tunnel-east \
  --field-selector metadata.name=tunnel-east-setup
```